**Q: How does the payroll-prep run sheet end?**

It ends with the approval question. In the payroll-prep skill of Anthropic's Small Business plugin, the last thing on the run sheet is a question to the business owner, stated as a total and a date. The sample wording covers the number of people, the hours, the cash going out, the pay date and the count of open flags (problems marked on individual employees' lines):

> 5 people, 230 hours, USD 10,652 out on March 20, with 2 flags still open. Stage it?

The closing words, "Stage it?", ask the owner for the yes that the whole sheet leads up to.